# Acceptance criteria: prefix check coverage for a research agent

**Context.** The agent uses the Claude Messages API with `claude-mythos-5-2`, a model with preserved thinking. A thinking block fails the prefix check when something ahead of it changes after Claude produced it. The setting `thinking.block_binding.prefix_mismatch_behavior` is in beta and needs the header `anthropic-beta: thinking-binding-controls-2026-08-01`.

**Criterion 1: the test has been seen failing.**
*Given* a session driven by the agent's own code, with prompts hard enough that the first response holds a `thinking` block,
*when* a `system` prompt is added on the third request only and requests send `"drop_block"`,
*then* `input_transformations` lists the thinking blocks that follow the change.
`"drop_block"` is chosen here because the response reports every invalid block, where an error would stop at the first. Until this criterion passes, no later result counts.

**Criterion 2: real sessions fail loudly.**
*Given* the deliberate change has been removed,
*when* real sessions run with the header and `"error"` on every request,
*then* any change the agent's code makes fails the build with a 400. This pairing produces the 400 on every model. Omitting the header voids the run, because the model might pass failing blocks without complaint.

**Criterion 3: the risky paths are exercised.**
The suite includes one session each that compacts, adds a tool late, changes instructions, switches models, and resumes. Plain turns never reach that code.

**Criterion 4: a red build is diagnosable.**
The log keeps the whole error message. The culprit sits before the first block named, and where the API can tell, the message says what differs, such as `system`, `tools`, the first differing message or block, content that is new or missing, or an earlier thinking block missing or out of order. No assertion may match that sentence, since its wording can change.